**Worked example: finding and placing a participant with the Zoom Web SDK**

Suppose participant 12345678 in a Zoom meeting is not in the breakout room, or smaller group, where the host expected them. The calls below come from the Breakout Rooms reference of the Zoom plugin for Claude in Anthropic's knowledge-work-plugins repository. They belong to `ZoomMtg.BreakoutRoom`, whose methods accept an options object with `success` and `error` callbacks.

A client can check the current user's own position:

```javascript
ZoomMtg.BreakoutRoom.getCurrentBreakoutRoom({
  success: (response) => {
    const { roomId, name, attendeeStatus } = response.result;
    console.log(`Current room: ${name}, Status: ${attendeeStatus}`);
  }
});
```

The `attendeeStatus` number has three possible meanings. A value of 1 is UNASSIGNED, meaning the user is not assigned to any room. A value of 2 is ASSIGNED_NOT_JOIN, for someone who has an assignment but hasn't joined yet. A value of 3 is IN_BO, which means the user is currently in a breakout room.

Room IDs can be looked up with `getBreakoutRooms`. Its answer lists the rooms in `response.result.rooms`, each with a `boId` (the room ID) and a `name`.

If the participant turns out to be unassigned, the reference's order is to fetch `getUnassignedAttendeeList` first, read `response.result.unassignedAttendeeList`, and then call `assignUserToBreakoutRoom` with `targetRoomId` and the numeric `userId`.

If the participant is in the wrong room, a different method moves them. Here `targetRoomId` holds the ID of the destination:

```javascript
ZoomMtg.BreakoutRoom.moveUserToBreakoutRoom({
  targetRoomId: 'destination-room-id',
  userId: 12345678,
  success: (response) => console.log('Moved:', response),
  error: (error) => console.error('Error:', error)
});
```